Some transactions for one wallet reach a fund accountant's ledger a couple of days after they occurred, and she wants her daily summary entry to wait for them. In TRES Finance that summary comes from a rollup rule, which consolidates repetitive sub-transactions into one entry per interval. The tres-rollup-rules skill in the TRES Finance plugin for Claude Code documents an optional field for her case: `bufferInDays`, the number of days to wait for late-arriving transactions.

Its default is 0, and like the other optional fields it should be set only when needed. To wait two days, the field goes inside the `rule` object beside the five required fields:

```json
{
  "internalAccountId": 123,
  "assetId": "ethereum_native",
  "platform": "ETHEREUM",
  "balanceFactor": "OUTFLOW",
  "fees": "INCLUDE",
  "bufferInDays": 2
}
```

For a wallet whose transactions arrive on time, Claude leaves `bufferInDays` out.